**Thinking stripping reaches past a `tool_result` breakpoint**

Thinking stripping, the default on Claude Haiku 4.5 (and on Claude Sonnet 4.5, Opus 4.1, Opus 4 and Sonnet 4 where still served), takes every earlier thinking block when a user message isn't a tool result.

```text
Assistant: [thinking 1] [tool_use]
User:      [tool_result, cache breakpoint]
Assistant: [thinking 2] [text]
User:      [text, cache breakpoint]
```

In this excerpt, the final text message removes `thinking 1`, which precedes the tool call, and `thinking 2`, which precedes the answer. The prompt cache misses from `thinking 1`. The breakpoint on the `tool_result` can't prevent that, since the block was cached as part of the content before it and is now gone.